**Q: I'm an analyst, and the figures Claude pulls for this project have to be right. What should I add to my prompt when accuracy really matters?**

Request source citations. When accuracy is critical in a financial analysis with Claude, include an explicit instruction in the prompt asking it to cite where its figures come from. You can attach it to an ordinary request, for example: "For Tesla (TSLA), Ford (F), and GM, retrieve only automotive revenue and gross margins for the last 4 quarters, and include source citations." Asking Claude to work step by step and show results between steps also lets you verify data before it is used in calculations.